`drawWebView` is a Zoom Layers API method that appears in two of the six layout patterns in the Immersive Experiences guide of the Zoom plugin for Claude. The game show pattern, described as custom positions with animated overlays, uses it together with `drawParticipant` and `drawImage`. The interactive dashboard pattern, described as participants plus live data panels, uses it with `drawParticipant` and does not list `drawImage` among its key APIs.